Three types of Developer API key exist for the Claude API: personal, service account, and the legacy workspace key. One choice at creation time in the Claude Console picks among them. A key tied to you becomes personal, a key tied to a service account becomes a service account key, and a key marked **Not linked** becomes a legacy workspace key. The setting that holds this choice is called **Linked account**.